**Do EFS test requests count as the customer's?**

**Q:** We hold the bucket for our first Enterprise Frontier Safeguards (EFS) customer. I was planning to verify things with some nasty red-team prompts, since they're only tests from our side. Fine?

**A:** Use harmless content instead. To verify an EFS setup on Claude Platform when you hold the bucket, you send test requests through the workspace with EFS on, with the customer's user profile ID in the `anthropic-user-profile-id` header. Anthropic attributes those requests to that customer, even though your team wrote them. After sending them, look for new objects under `slab/` or `safeguards-data/slab/` in your bucket. A different check applies if another workspace already sends data to that bucket, or if the customer holds their own.